Two engineers at a property management company disagree about the prompt that has Claude sort tenant maintenance requests. One skimmed some outputs and thinks it works. The other skimmed different outputs and thinks it doesn't. Neither has a number to point to.

Prompt evaluation settles this kind of argument. It is automated testing that gives objective metrics on whether a prompt for Claude is actually effective, and it takes the place of guessing. Where prompt engineering is about writing and improving a prompt, prompt evaluation is about measurement.

Instead of trading impressions, the engineers run the sorting prompt through automated tests on a variety of maintenance requests and read the resulting scores. Both then look at the same objective data when deciding whether the prompt needs more work.